**The Workspace object**

The Workspace object is what the Claude API's Create Workspace endpoint, `POST /v1/organizations/workspaces`, returns. It has these fields:

- `type`: always `"workspace"`
- `id` and `name`: the Workspace's ID and name
- `created_at`: an RFC 3339 datetime string
- `archived_at`: an RFC 3339 datetime string, or `null` if not archived
- `compartment_id`: the encryption compartment identifier
- `data_residency`: the data residency configuration
- `display_color`: the hex color used in the Anthropic Console
- `external_key_id`: the customer-managed encryption key configuration ID, or `null`
- `tags`: user-defined string key-value pairs
- `user_profile_id`: the attached profile's ID, or `null` if there is none